**I hit my limit in Claude Code. Is waiting the only choice?**

*I'm mid-project on a Pro plan and ran out. Do I really have to sit here until it resets?*

Waiting for the reset is one of several options. Individual Pro, Max, and Ultra subscribers can also enable usage credits, which let you keep using Claude on your plan past its limits. Another route is switching to a Claude Console account and purchasing API usage credits, which suits intensive coding sprints and is billed at standard API rates.

If this keeps happening, think about an upgrade. Pro users who consistently hit limits and need more capacity for larger repositories can move to Max, and Max users who consistently hit limits can move to Ultra.